An MCP server that has been streaming progress notifications over SSE and then finds it needs user input may still answer on that stream, provided nothing follows the answer. Model Context Protocol proposal SEP-2322 (Multi Round-Trip Requests, created 2026-02-03) permits this for the time being and notes that a later SEP could change it. The usual delivery involves no stream at all, only one standalone response. These rules apply in the workflow for ephemeral tools, those with no server-side state, to the incomplete response marked `"resultType": "input_required"`.